Use the Models API to query the limits and capabilities of Claude Haiku 4.5 programmatically. It lets a program ask Claude Platform for this information directly, so a developer does not have to look it up by hand. On the Claude API, the model is identified as `claude-haiku-4-5-20251001`, and the alias `claude-haiku-4-5` resolves to that pinned snapshot.